A sales engineer on a Claude Team plan gave prospects a link to a pricing explainer he built as an artifact. It worked for weeks, then stopped opening for all of them on the same morning.

He had chosen "Anyone with the link," which lets anyone holding the link open the artifact, including people outside his organization. On Team and Enterprise plans, that option depends on an organization setting called External sharing. If an owner turns External sharing off, these links stop working until it's turned back on, unless an owner has allowed that artifact individually.

That gives him two things to ask for: an owner can turn External sharing back on, or can allow this one artifact individually. When "Anyone with the link" is grayed out in the "Share" menu, an Owner or Primary Owner is the person to ask.